**Code review: a Go client for the Claude API moving to a cluster without SPIRE**

The pull request copies an existing service's authentication into a new deployment. It uses the Anthropic Go SDK (`github.com/anthropics/anthropic-sdk-go/v2`) and `github.com/spiffe/go-spiffe/v2`.

```go
source, err := workloadapi.NewJWTSource(ctx)
if err != nil {
	panic(err)
}
defer source.Close()

fetchJWTSVID := func(ctx context.Context) (string, error) {
	svid, err := source.FetchJWTSVID(ctx, jwtsvid.Params{Audience: "https://api.anthropic.com"})
	if err != nil {
		return "", err
	}
	return svid.Marshal(), nil
}

client := anthropic.NewClient(
	option.WithFederationTokenProvider(fetchJWTSVID, option.FederationOptions{
		FederationRuleID: os.Getenv("ANTHROPIC_FEDERATION_RULE_ID"),
		OrganizationID:   os.Getenv("ANTHROPIC_ORGANIZATION_ID"),
		ServiceAccountID: os.Getenv("ANTHROPIC_SERVICE_ACCOUNT_ID"),
		WorkspaceID:      os.Getenv("ANTHROPIC_WORKSPACE_ID"),
	}),
)
```

**Reviewer:** This is the SPIFFE form of Workload Identity Federation (WIF). It fetches a JWT-SVID, the signed token that carries a workload's SPIFFE ID, from the SPIFFE Workload API. The old cluster runs SPIRE, SPIFFE's reference implementation, which serves that API. The new self-managed Kubernetes cluster has no SPIRE or other SPIFFE implementation, so `fetchJWTSVID` has nothing to fetch from.

**Author:** Should I add a SPIRE deployment to this change?

**Reviewer:** That isn't necessary. WIF remains available to a Kubernetes cluster that lacks SPIRE, which can authenticate with its own projected service-account tokens and skip JWT-SVIDs.

**Author:** I had assumed WIF meant SPIFFE.

**Reviewer:** SPIFFE JWT-SVIDs are one identity source among several. WIF for the Claude API also accepts projected service account tokens from self-managed Kubernetes clusters, as well as Okta service application identities. The second one matters for our nightly export job, which is already a service application in Okta. That identity can be federated to the Claude API through WIF.

**Outcome:** Changes requested. The new deployment drops the SPIFFE fetch and follows the Kubernetes setup for WIF. The code above stays as it is in the cluster that runs SPIRE.